The `agent` field on a workflow run's thread in Claude Managed Agents (beta) shows which agent that thread runs. A workflow is a program the session's agent writes to run other agents. For an agent you listed in `predefined_agents` under `workflows` in the `multiagent` block, the field has that agent's `id` and `version`, as it does on the thread of a subagent you listed. For an inline agent, meaning one the workflow itself defines, it has `type` `inline` and neither an `id` nor a `version`.